**External MCP server config, Python Agent SDK?**

*Server runs as its own process, started with `python -m calculator_server`. Where does that go?*

It goes in the `mcp_servers` option of `ClaudeAgentOptions`. In the Claude Agent SDK for Python, an external MCP server that runs as a separate process is an entry in that dict: the key is the name you give the server, and the value is a dict holding `"type": "stdio"` and the `"command"` to launch. Add `"args"` when the command needs arguments, and leave it out when it doesn't.

```python
options = ClaudeAgentOptions(
    mcp_servers={
        "calculator": {
            "type": "stdio",
            "command": "python",
            "args": ["-m", "calculator_server"]
        }
    }
)
```